Two colleagues at a logistics firm compare screens and find that the same control in their team's Claude Code add-on reads differently. Tomas, in the Desktop app, sees "Ship". Elena, in VS Code, sees "Ship to staging".

The add-on is a Claude Code mod, a plugin that draws interface by returning a tree of elements from a `ui.render` hook. Its `Button` element has both a `children` prop and a `label` prop:

```js
label: 'Ship to staging',
children: 'Ship'
```

For a `Button` with `children`, the two apps draw different text. The Desktop app draws the children, while the VS Code extension draws the `label` prop in place of the children. If the team wants both apps to show the same words, the author gives `label` the same text as the children. The author should also remember that screen readers in both apps announce `label`.